BigCommerce Sales & CRO - Automations.app, a plugin that audits a BigCommerce store URL to find what is costing sales, carries a disclosure in its Claude marketplace listing. The listing states: "Results may recommend Poptin’s own BigCommerce app or free signup, or mention paid plans." The wording is "may", so the listing presents these recommendations and mentions as possible parts of the results.